A school-lunch ordering service runs its internal tools on port 8443. Its developer plans to point Anthropic's bucket alerts there, register the same address twice (once for bad news, once for good news) and pick the alert types later.

Each part of that plan conflicts with the rules for organization webhook endpoints, a Claude API beta (header `webhooks-2026-10-07`). The `url` must use HTTPS on port 443 and a public domain name; an IP address isn't accepted. Two enabled endpoints in one organization can't share a URL. A create request must also list at least one event type in `enabled_events`.

One endpoint that lists both customer-owned storage events covers the need:

```json
{
  "url": "https://example.com/anthropic-webhooks",
  "enabled_events": [
    "external_storage.failed",
    "external_storage.recovered"
  ]
}
```

Endpoints are created with the Admin API under `/v1/organizations/webhooks`, in an organization that has organization webhooks turned on.